An uncapped session stays uncapped in Claude Managed Agents (beta `managed-agents-2026-04-01`), however it got that way. Perhaps you left the spend limit out when you called `POST /v1/sessions`. No later request can supply one to that session. Or perhaps the session began with a limit and you cleared it with this body on `POST /v1/sessions/$SESSION_ID`:

```json
{ "budget": null }
```

After that request the limit cannot come back. Both outcomes concern the `budget` field, which is create-only and whose removal works in one direction.